**Declaring deep links into a native app**

Deep links from a connector into a native app can be declared when submitting to the Claude Connectors Directory, provided the submitter owns that app. Authors should know two limits: matching looks at the scheme alone, and such links won't open in Claude Desktop. The declaration goes into the allowed link URIs list, the connector's set of declared link targets, as a custom URI scheme entry such as `myapp:`.